**A TypeScript agent with Claude Code's prompt and your project's conventions**

Suppose a TypeScript agent should work from Claude Code's coding-agent prompt and also follow the guidelines a team keeps in CLAUDE.md. These come from two separate options in the Claude Agent SDK, because the preset does not control CLAUDE.md loading. The coding-agent prompt is selected through `systemPrompt`, and the project file is enabled through `settingSources`. Both go into the options of `query()`:

```typescript
import { query } from "@anthropic-ai/claude-agent-sdk";

for await (const message of query({
  prompt: "Add a new React component for user profiles",
  options: {
    systemPrompt: {
      type: "preset",
      preset: "claude_code" // Use Claude Code's system prompt
    },
    settingSources: ["project"] // Loads CLAUDE.md from project
  }
})) {
  // ...
}
```